Fatima administers Canvas LMS for a university with Claude for Education. Halfway through the LTI key form, she reaches a field for a login address and another labeled JWK method, and she is tempted to reuse the launch address she typed earlier.

Each of those fields has its own value in the Developer Key for the Claude LTI, the LTI 1.3 integration that connects Claude for Education to Canvas:

- **OpenID Connect Initiation Url:** `https://claude.ai/api/lti/login`
- **JWK method:** `https://claude.ai/api/lti/keys`

Both addresses contain `/api/lti/` in the path. The launch address, `https://claude.ai/lti/launch`, has no `/api/` segment and belongs in the Redirect URIs and Target Link URI fields instead. Fatima enters all of these under Admin -> Developer Keys while signed in as a Canvas administrator.